**Q: I have a baseline score for my prompt. Which techniques are worth trying next, and how do I know whether they're working?**

After the baseline, which is the evaluation score of your initial prompt, Claude Academy's "Claude with Amazon Bedrock" course recommends applying prompt engineering techniques systematically. It names these examples:

- Being more specific.
- Adding output formatting requirements.
- Using structured prompts.
- Implementing multi-shot examples.

The evaluation score tells you whether they work. Each technique should improve that score, which gives you measurable progress toward your goal. Apply a technique, re-evaluate to verify better performance, and repeat those two steps as you refine the prompt.